**How to work with the Claude Code VS Code extension after 2.1.307**

These steps follow the changes that Anthropic's changelog records for Claude Code 2.1.305 and 2.1.307.

1. **Name your extra certificate file in a place the extension reads.** As of 2.1.307, the extension's own requests filter their trusted certificates the way the Claude Code command-line tool (the CLI) does. Those requests also trust the file named by `NODE_EXTRA_CA_CERTS`, provided that it is named in the environment or in user settings. Voice dictation was changed in the same version to filter its trusted certificates as the CLI does.

2. **Check the microphone button when dictation ends unexpectedly.** Dictation stops by itself after 15 seconds without recognized speech, or at the 2-minute limit. Version 2.1.307 added a notice on the button that says why it stopped and that the text so far is kept.

3. **Act on usage warnings.** Version 2.1.305 reworked Claude Code's `/usage` command so that every warning is a one-line fix naming its source, and the `f` key applies the fixes. The same fixes appear in VS Code and in `/doctor`.

4. **Put Claude Code's screen reader options in the right settings.** The `axScreenReader` setting and a `CLAUDE_AX_SCREEN_READER` entry in a settings `env` block apply only when they come from user, managed or `--settings` settings. The 2.1.307 entry records this rule and dates it to 2.1.305. If either option is defined in some other settings file, move it to one of those three.